**My understanding is that ordinary participants in a Zoom Video SDK web session can't start or stop the cloud recording. Does that hold?**

It holds. The Zoom plugin's Video SDK for Web recording guide says that only the host or manager can control cloud recording, and that regular participants can only consent. Consent applies to individual recording, where a participant answers with `acceptIndividualRecording()` or `declineIndividualRecording()` on the recording client. The guide's React example, `RecordingControls`, reflects this split: the start, pause, resume and stop buttons render only when `isHost && canRecord` is true, while the consent dialog has no host check.